To get tidy output from an invoice-parsing script, a bookkeeping startup pinned the randomness low and began the model's answer for it with an opening brace. Both habits need to go before the script runs on Claude Opus 5.6.

The first habit uses sampling parameters. Messages API requests to `claude-opus-5-6` must omit `temperature`, `top_p` and `top_k`. The second is prefill: ending `messages` with a partly written assistant turn, which Claude Opus 5.6 requests must not do. Breaking either rule can return a 400 error. A compliant Python request carries none of the three parameters and ends on the user's turn:

```python
client.messages.create(
    model="claude-opus-5-6",
    max_tokens=4096,
    messages=[{"role": "user", "content": "Extract the vendor and total as JSON: ..."}],
)
```